**Does the Microsoft 365 add-in follow the same telemetry length limit?**

*We set `otlpAttrMaxChars` to 200,000 for Claude Desktop on 3P. Will the Claude add-in for Microsoft 365 capture content that long too?*

No. `otlpAttrMaxChars` ("Telemetry attribute length limit", since version 2.31226.0) caps the characters of captured telemetry content, and the Claude add-in for Microsoft 365 handles it differently from tasks and Code sessions. The add-in treats any value above 32,000 as 32,000, so your 200,000 setting works out to 32,000 characters there.

The default differs too. With the key unset, the add-in uses 4,000 characters, whereas tasks and Code sessions use 61,440.